`created_at[gte]` and `created_at[lte]` are optional date-time query parameters of `GET /v1/deployments`, which lists deployments in the Claude API's Managed Agents beta. The first returns deployments created at or after the given time, and the second returns those created at or before it. Both bounds are inclusive, so a deployment created exactly at a boundary time is returned.

```bash
curl -g "https://api.anthropic.com/v1/deployments?created_at[gte]=2026-03-01T00:00:00Z&created_at[lte]=2026-03-31T23:59:59Z" \
    -H 'anthropic-version: 2026-10-21' \
    -H 'anthropic-beta: managed-agents-2026-04-01' \
    -H "Authorization: Bearer $ANTHROPIC_API_KEY"
```